**`handle_zoom()` manual test in the Claude Cookbook zoom-tool notebook**

`handle_zoom()` is the Python helper in the Claude Cookbook zoom-tool notebook that crops a region from the original image and magnifies it. The notebook tested it by hand on the top 30% of a 1325x777 chart, which Claude sees at its original size.

```python
view = prepare_image(chart_image)
result = handle_zoom(chart_image, view.size, x1=0, y1=0, x2=view.width, y2=int(view.height * 0.3))
```

`prepare_image()` resizes an image to the size Claude will see and left this chart unchanged. The call cropped a 1325x233 px region and returned it magnified to 2576x453 px.